To learn how many requests in a Claude batch succeeded, a Java program first waits for the batch to end. It tests the status with `equals`, sleeps between checks, for example one minute with `Thread.sleep(60_000)`, and reloads the batch by its ID on each pass. In the Anthropic Java SDK's Message Batches API, the reload is `batches().retrieve(...)` and the final tally is `batch.requestCounts().succeeded()`.

```java
MessageBatch current = client.messages().batches().retrieve(batch.id());
while (!current.processingStatus().equals(MessageBatch.ProcessingStatus.ENDED)) {
    Thread.sleep(60_000);
    current = client.messages().batches().retrieve(current.id());
}
System.out.println(current.requestCounts().succeeded());
```